A new analyst at a regional credit union has been asked to brief her manager on how banks are putting self-directed software to work, and she wants a single overview she can cite with a date.

Anthropic published an article on this subject, "Building AI agents for financial services", on October 30, 2025, under the Claude Platform product. It covers how financial institutions deploy autonomous AI systems, known as AI agents, to improve operations while navigating regulatory complexity and risk. The article states that in financial services these agents are moving beyond pilot programs to deliver concrete business value in banking, wealth management and insurance. For her briefing, she can cite the title, name Anthropic as publisher, and give the October 30, 2025 date so readers know when its claims were made.